**I'm new to administering this. What options do I have for restricting what Claude does in GitHub through the built-in server?**

The `managedMcpServers` entry for the local GitHub connector in Claude Desktop on third-party inference has three limiting fields. Broadest is `readOnly`, which strips every write tool from the server so that Claude never sees one. Next comes `toolsets`, which picks the github-mcp-server tool groups to register, so you can offer repositories and pull requests while leaving out the Actions tools. Most specific is `toolPolicy`, which locks the approval state of individual tools. This entry combines the first two:

```json
{
  "name": "GitHub",
  "server": "github",
  "clientId": "OAUTH_APP_CLIENT_ID",
  "toolsets": "context,repos,issues,pull_requests",
  "readOnly": true
}
```